**Review outcomes for a change to a live Linked billing app**

Anthropic's review of a change to a live Linked billing app (Claude Platform OAuth, beta) ends in one of two ways. Approved: the app is live again, any eligible customer can link, the Claude Console hides the **Test users** list, and the testing cap rules, such as the required spend cap of $50 USD or less, stop. Not approved: the status changes to **Not approved**, and the test-user limit and testing cap rules remain.